**I'm new to this and trying to plan ahead. What kinds of tools does the finance plugin in Anthropic's knowledge-work-plugins repository expect me to hook up?**

The finance plugin defines six connector categories. Each has a placeholder, which is a label beginning with `~~` that the plugin's files use to stand for whatever tool you connect in that category:

| Category | Placeholder |
|---|---|
| Data warehouse | `~~data warehouse` |
| Email | `~~email` |
| Office suite | `~~office suite` |
| Chat | `~~chat` |
| ERP / Accounting | `~~erp` |
| Analytics / BI | `~~analytics` |

Two of the placeholders are shorter than their category names: ERP / Accounting is written `~~erp`, and Analytics / BI is written `~~analytics`. Those same two categories have no included server, because there are no supported MCP servers for them yet.